**What evidence comes with a flagged session?**

*Experienced with scanners that give a score and nothing else. When risk detection in self-hosted Claude Managed Agents flags something, what do I get to work with?*

You get findings. A finding is one risky act in a session, and it comes with excerpts from the transcript and a type of risk, such as **Followed a prompt injection**. Most findings, though not all, include a recommended fix with a link to the page where you make it. Examples by location:

- **Agent:** turn off tools that the agent doesn't need, or change a tool's permission.
- **Vault:** move a secret into a vault, or replace it.
- **Memory store:** edit or remove a memory.